An error from a connected system reveals nothing about the data that system holds. The estate-and-tax-brief skill in Anthropic's Claude for Financial Advisors plugin applies this to reads with mixed results, where certain calls got answers and certain calls failed. A field labeled "— not available ([system] returned an error: …)" shows up in the brief as "— pending [system]" with the error attached, while the fields that were filled are used as they came and never get a pending marker. A read with this mix of answers and errors comes back with the status `OK`.